Five things hold on a pitch deck slide whichever template is in use. Two are stated as musts: text that can be read against its background, and tables built as actual table objects. The other three are proper sizing of charts and images, consistent formatting across parallel elements, and content that fills its space appropriately. These constants close the formatting standards reference of the pitch-deck skill, which ships in the Pitch Agent plugin of Anthropic's anthropics/financial-services repository.